**Q: Fetched a Claude Tag channel, several settings are null. Meaning?**

By default, Get Slack Channel in the Claude Tag beta API (`GET /v1/organizations/claude_tag/slack_channels/{id}`) fills `settings` with what the channel itself stores. A null there means that the setting is not set on the channel and is inherited. To see what applies in the channel once the settings levels above it are taken into account, ask for inherited values:

```
GET /v1/organizations/claude_tag/slack_channels/{id}?include_inherited=true
```

In that mode `enabled` and `guest_policy` are never null. The request fails with 503 if a settings level could not be read, because the API will not resolve values against such a level.